**Q: Our tool embeds srt and reads some settings from the checked-out repo. My instinct is that `allowAppleEvents` shouldn't be one of them. Am I right?**

You are. The README of Anthropic Sandbox Runtime (`srt`) says that embedders should source `allowAppleEvents` only from trusted user-level configuration, and never from project-local files in a checked-out repository. Reading it from such files would let an attacker-authored project elevate its own sandbox permissions.

The option, false by default, allows Apple Events and Launch Services open requests from the macOS sandbox. According to the README's warning, enabling it means the sandbox no longer provides code-execution isolation, since applications launched via `open` run outside the sandbox's restrictions.